The code is written, and a developer at a bike-share maintenance startup wants to try it against real Claude agents signing in to the company's MCP server. Nothing can be tested yet.

The feature involved is workload authorization grants in Claude Managed Agents: short-lived JWTs that Anthropic presents to an OAuth server to identify an agent and its organization. They are in beta on the Claude API and available by request. To test a server against them, the developer asks for access at https://claude.com/form/workload-authorization-grants. The Managed Agents beta header is `managed-agents-2026-04-01`.

Data handling has its own terms. The feature is not eligible for zero data retention (ZDR), with one exception: self-hosted Managed Agents under Legacy ZDR. Sessions are stateful resources, so their transcripts remain until the developer deletes them.